**No speedup on the initial cached request**

A developer who has just enabled prompt caching in the Claude API may see a request take about as long as it did before. That result is expected when no cache entry exists yet: every token must be processed, and the request's extra job is to save those tokens for later calls. This step is cache creation, and it happens on the first call that carries `"cache_control": {"type": "ephemeral"}` on a content block.